If a teammate pulls a shared `.mcp.json` containing `${API_KEY}` but has never set `API_KEY`, the reference has no value and no fallback. The remedy is to set the variable or to rewrite the reference in the `${VAR:-default}` form. Running `claude mcp list` reveals the problem, because Claude Code prints a missing-variable warning for the affected MCP server. One case stays silent: protected credential variables such as `NPM_TOKEN`, when used in the `url` or `headers` of a remote server, are read as empty without any warning.